**A thread in my Managed Agents workflow run emitted `session.error` with `model_overloaded_error`. Is that thread dead?**

Check `retry_status.type` before deciding. A value of `retrying` means the server is attempting the request again and the thread is still working. A value of `exhausted` means the thread has failed.

In Claude Managed Agents (dynamic workflows, beta), a run's agents work in session threads, and this `session.error` arrives on the thread's own stream. It has one of two types: `model_rate_limited_error` when one of the thread's model requests is rate limited, or `model_overloaded_error` when the model is overloaded. Read `retry_status.type` the same way for both.